**Q: Our fund backs a lot of AI startups, and several founders keep asking about Claude. Does Anthropic have any formal way of working with investors like us?**

Yes, Anthropic runs the Anthropic VC Partner Program, through which it partners with venture capital firms that back fast-growing, AI-native startups. The invitation to apply is aimed at funds that meet two descriptions: they are actively investing in founders who build on AI, and they want to connect their portfolio companies with Claude. If your fund fits both, Anthropic says it would "love to hear from you." Joining starts with an application, which is on the program's page at https://claude.com/contact-sales/vc-partner.